The `usage.server_tool_use` object in a Claude API response has no field for the tool search tool, because tool search is not metered as a separate server tool. Its effect on usage appears in input tokens: the tool definitions that a search loads into Claude's context are counted as input tokens, the same as any other tool definition.